Alice Palmer's detection engineering team has just opened a second Google Cloud project for a new lab. The first project was set up months ago for their vulnerability validation work with Claude, and she has blocked out an afternoon to apply to Anthropic all over again.

She can skip the application. Her organization is approved for the Cyber Verification Program (CVP), which adjusts Anthropic's cyber safeguards for verified security professionals, and an approved organization can add another cloud account afterward. Alice links the new account to the same Anthropic organization in the Verification Portal.

Linking alone does not finish the job on her platform. On Google Cloud Agent Platform and on Amazon Bedrock, the organization must also turn on its CVP access tier for the new account. For Google Cloud, she does this under **Programs** in the Verification Portal.